**Fetching or removing one skill**

When a developer knows a skill's ID and wants to fetch that one skill from the Claude platform's Skills API, the request is **GET** `/v1/skills/{skill_id}`, the endpoint called Get Skill. Removing the skill takes a request to the identical path with the method changed: **DELETE** `/v1/skills/{skill_id}` is the endpoint called Delete Skill.

```
GET    /v1/skills/{skill_id}
DELETE /v1/skills/{skill_id}
```